After a routine dependency upgrade, the internal admin dashboard at an insurance quoting startup shows blank columns for its Anthropic organization data. Every request still succeeds, and the logs show no API errors.

The likely cause is API version `2026-10-21`, which newer Anthropic SDK and `ant` CLI releases send by default. On that version, several Admin API responses no longer include old fields, and no error says so. The dashboard has to read the new fields.

The affected responses are RBAC (role-based access control) groups, group members and roles, organization and workspace rate limits, API keys, and some Claude Enterprise Analytics reports. For example, rate limit lists return `group.type` in place of `group_type`, RBAC roles return `display_name` in place of `name`, and API keys return `scope`, with different values, in place of `workspace_id`. The developer searches the dashboard code for each old field and updates the reads.